Switching to a different organization inside your agency's tenant is not something a Claude for Government user can do alone. The request starts with the owner of your organization, and that owner can forward it to a tenant administrator. Before asking, you can check where you are currently placed by opening the Account tab and reading the Organization field.